The inventory-planner skill in Anthropic's small-business plugin tells Claude not to recommend reordering a zero-velocity item, meaning one with no units sold in 28 days. Its reasoning is that "No sales means stop buying, not buy more." The skill also tells Claude not to report units without dollars, because the owner thinks in cash.